**I'm new to Claude and nervous about setting things up wrong. What's the correct way to keep context between chats, and am I locked in once I choose?**

There is no right answer, and you can change your mind later. Three options are open to you. Claude's memory, when turned on, takes notes on what you tell it with no effort from you, though Claude chooses the contents and you need to read them occasionally. A folder of files that Claude can open holds exactly what you put there and can be shared, but you must keep it current. The third option is both: memory for how you like to work, files for each project's details.